Dmitri looks after the web servers of a language school. He plans to let students' Claude assistants enroll them in classes, so he is about to type a set of Anthropic IP addresses directly into his server configuration and consider the job finished.

Hardcoding is the approach Anthropic recommends against. The traffic he wants to admit is agentic browser use: some Claude products, including Claude Duet, complete tasks at a user's direction through an Anthropic-hosted browser that identifies itself with the `Claude-Agent` token. Its IP addresses are listed under Claude-Agent at https://claude.com/.well-known/sail, and they may change over time. A typed-in list could fall out of date.

Dmitri should have his rules update automatically from that file. The publication format is described in draft-kelley-webbotauth-sail-00, which is not yet a standard and may evolve over time.